# How to set a minimum `ant` CLI version for a Managed Agents project that uses memory

This procedure applies to Anthropic's `ant` CLI and to Managed Agents (CMA). It picks a version floor from the releases that introduced each feature.

**Step 1. Start with Memory.** API support for the Managed Agents Memory public beta was added in 1.3.0 on 2026-04-23. That release also began sending the filename and content type when input is read from files.

**Step 2. Check for the memory beta header.** The `agent-memory-2026-07-22` beta header was added in 1.16.0, released on 2026-07-02. The date inside the header's name is part of the identifier and differs from the release date.

**Step 3. Check for dreaming.** API support for the feature called dreaming came in 1.17.0 on 2026-07-10. A later release, 1.23.0 (2026-08-13), added `output_behavior` to dream creation, which chooses between creating a new memory store and updating the input store in place.

**Step 4. Add deployment needs.** Managed Agents deployments and environment variable credentials were both added in 1.12.0 on 2026-06-09.

**Step 5. Add session needs.** Version 1.19.0 (2026-07-22) brought model effort, initial session events and threads delta streaming to the CLI's Managed Agents coverage.

**Step 6. Take the highest number.** A project with Memory and deployments arrives at 1.12.0. Adding dreaming raises the floor to 1.17.0, and adding initial session events raises it to 1.19.0.